**Q: I assumed the Agent SDK's Python `@tool` decorator goes on bare, with no arguments. In Anthropic's agent-sdk-workshop every tool passes things into it, though. What are they?**

A: The decorator takes three arguments, in this order: the tool's name, a description, and a schema of its inputs. The description guides the model, so it is worth stating what the tool does and when to use it. The schema is written with Python types, as a dict from each input name to its type.

```python
@tool(
    "send_slack_message",
    "Send a message to a Slack channel. Use for notifications and alerts. "
    "Returns confirmation, does not wait for replies.",
    {"channel": str, "message": str},
)
async def send_slack_message(args: dict) -> dict:
```

Here the schema declares two string inputs, `channel` and `message`, and the description also tells the model that the tool doesn't wait for replies.